**"Couldn't reach the MCP server." as an OAuth discovery failure**

"Couldn't reach the MCP server." is the message with which a Claude connector's connection fails when OAuth discovery finds no metadata. This happens when both discovery paths are missing: the remote MCP server's `401` has no `WWW-Authenticate: Bearer resource_metadata=…` header, and the well-known paths on its origin return `404`. Claude then never learns where the authorization server is. A common symptom is that the MCP server receives the initial request while the authorization server sees no traffic at all.